**Matching a stopped Claude Design migration to its start**

To find out whether a member stopped a migration of Claude Design projects to claude.ai artifacts, take the `design_systems_migration_id` (a value like "dsmg_01HX...") from the `design_systems_migration_started` activity in the Claude Compliance API feed and look for a stop record with the same ID. Expect zero or one match, since each migration gets at most one such record and requests that were not accepted leave none. The record to search for in `GET /v1/compliance/activities` has the type `design_systems_migration_stop_requested`.